**Q: What are the basic day-to-day operations Claude can do through the Kubernetes MCP Server? I'm mostly thinking of looking at resources, deploying YAML and reading logs.**

All three are covered. The Kubernetes MCP Server, a plugin in the Claude marketplace, offers what its listing calls a "Unified kubectl API for managing resources," with one tool per operation:

- `kubectl_get` gets or lists resources.
- `kubectl_describe` describes resources.
- `kubectl_create` creates resources.
- `kubectl_apply` applies YAML manifests.
- `kubectl_delete` deletes resources.
- `kubectl_logs` gets logs.

For your cases, looking at resources maps to `kubectl_get` and `kubectl_describe`, deploying YAML maps to `kubectl_apply`, and reading logs maps to `kubectl_logs`. Note that listing is handled by `kubectl_get`, the same tool that fetches resources, and that the set includes deletion as well as read operations.